# Questions and answers: where Claude Code saves a choice, and who gets it

**Where does a default model picked with `/model` go?**
Claude Code stores choices saved for new sessions in your user settings file, `~/.claude/settings.json`.

**Another tool generates that file for me. What happens?**
If you can't write to it, for instance because it is generated or linked to a read-only copy, the change works in the current session and is gone in the next one. Put the key in the tool that produces the file, or replace the file with a writable one.

**The file is writable, so why did my change vanish?**
Find out whether the change was meant for one session only, and whether a level with higher precedence sets the same key.

**Can I choose where a permission approval is saved?**
That depends on the interface. The VS Code extension's approval card lets you select the destination file, including the project's shared `.claude/settings.json`, where the rule changes for everyone. The CLI writes only to your local file, `.claude/settings.local.json`.

**Does every key committed in `.claude/settings.json` apply to teammates?**
No. Claude Code ignores some keys in a repository file. Check the settings index for a scope other than `Any file`. A repository file can still turn off a few such keys, and the Scope line of each one's entry says so.

**Can the shared file set telemetry export variables in `env`?**
Apart from a few off values, those variables never apply from the shared file.